**Q: One of our engineers left for a competitor and we think some internal notes went along. What would the claude-for-legal infringement triage check if we treat this as a trade secret question?**

In trade secret mode, the ip-legal plugin's infringement-triage skill has Claude walk three factors: secrecy, reasonable measures and misappropriation. It also raises flags on two more issues, preemption and reverse engineering. The skill's examples include a case much like yours:

```
/ip-legal:infringement-triage "former engineer took notes on our model architecture to a competitor — possible trade secret?"
```

Expect a list of flags showing what favors each side and what is mixed. The skill tells Claude never to conclude, so the decision stays with an attorney.